**Keeping network control without filesystem isolation in Claude Code**

A Claude Code user may want the sandbox to keep controlling outbound network traffic (network egress) without also isolating the filesystem. The release of July 20, 2026, Claude Code 2.1.216, introduced a way to separate the two: filesystem isolation could be skipped and egress control retained. The setting added for that purpose is named `sandbox.filesystem.disabled`.